The priority output of an element chart is the list of elements still short of proof, called the gap list in civil mode and the needs-evidence list in patent mode. It sits after the table and after the defenses and thresholds, which cover affirmative-defense and pre-pleading Iqbal/Twombly flags for civil claims and invalidity, indirect and willfulness flags for patents. Behind it come a summary of strongest and weakest elements, a conclusion line and citation verification. This order is set by the `/claim-chart` skill in Anthropic's claude-for-legal repository.